Can `claude-mythos-preview` be used from an app written against Apple's Foundation Models framework? Yes, and so can three other Mythos IDs: `claude-mythos-5`, `claude-mythos-5-1` and `claude-mythos-5-2`. Three Fable IDs join them, namely `claude-fable-5`, `claude-fable-5-1` and `claude-fable-5-2`. These seven are the Fable and Mythos entries in the supported model list of Claude for Foundation Models, the Swift package with beta status on the Claude API.